An expense tracker built during the structured outputs beta still sends its receipt schema in a field named `output_format`. During a cleanup, someone removes an old-looking header from the HTTP client, and every extraction request starts returning a 400 error.

The Claude API's `output_format` field is deprecated. It works only when the request includes the `structured-outputs-2025-11-13` beta header, and the API answers with a 400 when that header is absent.

There are two ways out. The quick one is to restore the `structured-outputs-2025-11-13` header and keep `output_format` for now. The recommended one is to move the schema to `output_config.format`, the current setting for JSON outputs, which make Claude's response follow a schema. That location requires no beta header, so once the schema sits under `format` inside `output_config`, the tracker can leave the header out.